# Reply to a colleague: "Can we get Claude Opus 5.6 thinking on our Azure-hosted Foundry setup?"

Hi Priya,

Not on that hosting option, going by the adaptive thinking model lists. Adaptive thinking is the mode in which Claude judges, request by request, whether to think and how much. Microsoft Foundry can be hosted on Anthropic or hosted on Azure, and each option has its own list of models for this feature.

Microsoft Foundry (hosted on Azure) names three Opus models for the Messages API: Claude Opus 5.5, Claude Opus 5, and Claude Opus 4.8. Claude Opus 5.6 isn't one of them, so the place to look is Microsoft Foundry (hosted on Anthropic), which lists it.

You also asked about the older jobs. Claude Opus 4.8 is the lone 4.x-generation model on the Azure-hosted list. The jobs pinned to Claude Opus 4.7, Claude Opus 4.6, or Claude Sonnet 4.6 have no adaptive thinking listing there.

Comparing the two lists is simple. The Azure-hosted option has 7 models and the Anthropic-hosted option has 17, and each of the 7 is also among the 17. Any model you use for adaptive thinking on the Azure-hosted side is therefore listed on the Anthropic-hosted side too.

One thing that changing hosts won't add is Managed Agents. Both Foundry options show adaptive thinking as "Available" for the Messages API, and neither lists Managed Agents for it. The same holds for Claude Models on Google Cloud (Google managed), in case that was your fallback.

To request the feature explicitly in a Messages API call, include this setting:

```json
{
  "thinking": {"type": "adaptive"}
}
```

Sam